# The First Four Steps of the Skill Creation Process in plugin-dev

The plugin-dev plugin in the GitHub repository anthropics/claude-plugins-official includes a skill called skill-development, which guides the building of skills for Claude Code plugins. A skill is a folder containing a SKILL.md file of instructions plus optional bundled resources. The skill-development skill defines a "Skill Creation Process" that is meant to be followed in order. A step is skipped only when there is a clear reason it does not apply.

**Step 1: Understand the skill with concrete examples.** Examples of real use come either directly from the user or are generated and then validated with the user's feedback. This step can be skipped only when usage patterns are already clearly understood, and it is still valuable when the skill already exists. It ends once the functionality the skill should support is clear.

**Step 2: Plan the reusable contents.** Each example is analyzed twice: first by considering how to execute it from scratch, then by identifying which scripts, references and assets would help when the workflow is repeated. The output is a list of resources to include.

**Step 3: Create the structure.** Two shell commands set up the folder:

```bash
mkdir -p plugin-name/skills/skill-name/{references,examples,scripts}
touch plugin-name/skills/skill-name/SKILL.md
```

The generic skill-creator uses `init_skill.py` for this job. Plugin skills use a simpler manual structure, created directly in the plugin's `skills/` directory.

**Step 4: Edit the skill.** The reader of the finished skill, whether new or existing, is another instance of Claude. The author therefore concentrates on information that is beneficial and non-obvious to Claude: procedural knowledge, domain-specific details and reusable assets.